**Code review: the result of an MCP `list_users` tool**

The change under review adds a `list_users` tool to a Model Context Protocol (MCP) server built against specification version 2026-07-28. The tool declares an `outputSchema`, the JSON Schema for its structured result:

```json
"outputSchema": {
  "type": "array",
  "items": {
    "type": "object",
    "properties": {
      "id": { "type": "string" },
      "name": { "type": "string" },
      "email": { "type": "string" }
    },
    "required": ["id", "name", "email"]
  }
}
```

The submitted handler returns this:

```json
"structuredContent": {
  "users": [
    { "id": "1", "name": "Alice", "email": "alice@example.com" },
    { "id": "2", "name": "Bob", "email": "bob@example.com" }
  ]
}
```

**Blocking comment.** The schema promises an array, but the handler returns an object that wraps one. Once a tool publishes an output schema, the server MUST produce structured results that conform to it, and clients SHOULD validate against it, so a validating client would find a mismatch here. The wrapper is also unnecessary. `structuredContent` accepts any JSON value, whether object, array, string, number, boolean or null, as long as it fits the `outputSchema` when one is defined. Return the array directly:

```json
"structuredContent": [
  { "id": "1", "name": "Alice", "email": "alice@example.com" },
  { "id": "2", "name": "Bob", "email": "bob@example.com" }
]
```

**Second comment.** The handler puts nothing in `content`, the field for unstructured items. For backwards compatibility, a tool with structured output SHOULD also send that JSON, serialized, in a TextContent block, meaning an item with `"type": "text"`. Please serialize the array and add it there.